**`sshTransport` and `sshClientPath` under a bootstrap server or the Enterprise Admin Console**

`sshTransport` and `sshClientPath`, the Claude Desktop keys that control the SSH client for remote sessions, can be set in the Windows registry. An organization that delivers configuration through a bootstrap server or the Enterprise Admin Console must set its values there, not only in the registry. An available bootstrap response, or the console's configuration, replaces both registry values. The replacement happens even when the response or configuration leaves the keys out.